**`$ANTHROPIC_BASE_URL` in cURL examples for a self-hosted server**

`$ANTHROPIC_BASE_URL` is the shell variable that replaces `https://api.anthropic.com` when a cURL example from the hosted Managed Agents guides runs against a self-hosted Claude Managed Agents server. Those cURL examples spell out the hosted address, so each one must be edited before it runs. SDK and `ant` CLI examples from the same guides reach your server once this variable and `ANTHROPIC_API_KEY` are set in the terminal. For the quickstart stack, run these lines in the directory that holds `.env`:

```bash
export ANTHROPIC_BASE_URL=http://127.0.0.1:8400
export ANTHROPIC_API_KEY=$(grep '^CMA_SERVER__API_KEY=' .env | cut -d= -f2)
```